**`display: "titles"` is the HIPAA exception within thinking**

Thinking titles, requested with `display: "titles"` on `/v1/messages`, are eligible for zero data retention (Legacy ZDR and the beta Enterprise Frontier Safeguards ZDR) but not for HIPAA readiness. They differ from thinking itself (`thinking`) and from adaptive thinking, which the Claude Messages API rates eligible for both ZDR and HIPAA. The API enforces this limit: when a HIPAA-enabled organization sends the `thinking-display-titles-2026-12-01` beta header, the request returns a 400 error.